**Q: If I downsize an image before uploading it to the Claude API, am I done with coordinate math entirely?**

For the copy you upload, yes. Resize it to the size Claude would have chosen, meaning the largest aspect-preserving size within the model's edge and visual-token limits (2576 px and 4784 on Claude 4.7 and later, 1568 and 1568 on other models). Claude's coordinates then apply unchanged to that copy, which makes this more reliable than letting Claude downscale and correcting afterward. Drawing on the full-size original still takes a conversion. If you sent 1456x819 in place of a 1920x1080 original, clamp each point to the sent size, then compute `x_original = x * original_width / resized_width`, and the same for y.